**When is a Managed Agents session with workflows really finished?**

*What exact condition should I check? Run ended? Session idle? Both?*

Both, in a specific form: the first `session.status_idle` whose `stop_reason` is `end_turn` while no dynamic workflow run is open.

This works in Claude Managed Agents (beta) because of how runs end. After `workflow_run.status_ended`, the server sends the agent an off-stream ending notice, and the session emits no `end_turn` idle until the agent has read it. The agent may start another run during that turn, so check your open runs again at the idle. In Python, with `open_runs` holding the IDs of runs created but not yet ended:

```python
if event.type == "session.status_idle":
    if not open_runs and event.stop_reason.type == "end_turn":
        break
```

An idle caused by your own request, such as an interrupt, doesn't count.